**A string that begins with `@` is read as a path**

Text from a form, ticket or chat message sometimes opens with `@`. Placed as is into a stdin body for Anthropic's `ant` CLI, a value like `@./notes.txt` causes that local file's contents to be sent to the Claude API in place of the text. The cause is the CLI's `@file` reference feature. To keep such input literal, escape the first character before building the body. In JSON the escape is `\\@`:

```json
{"system": "\\@./notes.txt"}
```